A hobbyist writing a garden-planning chat in Python resends the gardener's earlier messages on every turn and wants a one-line way to reuse them, plus a look at the token counts.

With the Claude Python SDK, automatic prompt caching is switched on by passing `cache_control` as a top-level argument to `client.messages.create`, next to `model` and `max_tokens`. The API stores the prompt up to its last cacheable block.

```python
import anthropic

client = anthropic.Anthropic()

response = client.messages.create(
    model="claude-opus-5-6",
    max_tokens=1024,
    cache_control={"type": "ephemeral"},
    system="You help people plan vegetable gardens.",
    messages=[
        {"role": "user", "content": "My plot gets morning sun only."},
        {"role": "assistant", "content": "Noted. What would you like to grow?"},
        {"role": "user", "content": "What did I say about sunlight?"},
    ],
)
print(response.usage.model_dump_json())
```

The last line prints the response's usage as JSON. Minimum token thresholds for caching still apply, and Amazon Bedrock (`bedrock-runtime`) rejects the top-level field with a 400 error.